**Why is `secret` null when I acknowledge a self-hosted work item? Is something misconfigured?**

A null there is expected. In the Claude API (beta), the `secret` field of a `BetaSelfHostedWork` object is the credential payload that the environment worker uses to execute that work item, a unit of work in a self-hosted environment. It may be populated when polling for work, and it is null on all other retrieval paths. Acknowledging an item is not polling, so it counts among those other paths. Note the wording "may be": the field's type is string or null, and a poll is not guaranteed to fill it. The pre-built environment worker in the SDKs and CLI calls the work endpoints automatically.